Someone tracing a family surname through a genealogy app gets an answer that trails off mid-investigation. No error was raised, and the app displayed what came back as if it were final.

The response's `stop_reason` may explain it. When a request to the Claude API uses server tools (tools that Anthropic runs, such as web search), the API executes the tool calls in a server-side agentic loop. On a long-running turn it might pause that loop and return the stop reason `pause_turn`. The turn is unfinished at that point.

To let Claude carry on, the app sends a subsequent request that passes the paused response back as-is: the original user message, then the response's content, unedited, as an `assistant` message. The continuation includes the same tools as the first request, and its own `stop_reason` needs checking because a continued turn can pause again.